**I'm using Claude in my browser. Where's the button for a spoken conversation, and how do I turn it off afterward?**

The steps for Claude's voice mode are the same on the web and in Claude Desktop. Log in to your Claude account, open a new chat, and select the sound wave symbol in the lower right corner of the chat window. As you talk, your words appear automatically in the chat input, and Claude responds once you've finished telling it your prompt. Voice mode doesn't end after one exchange: Claude remains in it until you click the "Stop" button, which also sits in the chat window's lower right corner.